**For our Claude Enterprise domain claim, I plan to enable both SCIM and JIT for safety. Also, how do SCIM accounts get tied to migrated ones?**

Pick one of them. Domain claiming, which migrates personal Claude accounts on your verified domain into the Enterprise workspace, requires JIT provisioning or SCIM as a prerequisite, but you shouldn't enable the two simultaneously. If both are active, SCIM takes precedence.

As for linking, when SCIM is enabled, provisioned accounts are linked to migrated accounts by email match. The email address is what connects a person's SCIM-provisioned account with the account that they migrated during the claim.